A developer who needs code generated, a bug worked through or a complex algorithm explained can turn to the coding assistance feature on You.com, which runs on Claude. Users of the platform can also upload files or run searches and get back responses synthesized from multiple sources. Both the Claude-powered coding feature and this interface are described in Anthropic's customer story on You.com.